**My state machine for the Claude Compliance API is simple: 403 means the project survived, 404 means it's gone. Any holes?**

Both transitions have holes for projects in the new projects experience. A 403 with the code `organization_compliance_restricted` in `error.details.error_code` can be returned after a previous call successfully deleted the project. So can a 403 that carries no error code. In either case the project may already be gone.

The 404 fails in the other direction. The Compliance API does not return every project in the new projects experience, so a 404 is no proof that the project or its files were removed. Give these responses a third state, such as "unknown", instead of recording the project as present or deleted.